A freight broker has an agent that clicks through an old carrier website and fills in booking forms, because the site offers no other way in. The agent was built on Claude Haiku 4.5. The developer moves it to Claude Haiku 5.5 on Google Cloud while keeping the old tool definition, and the screen-driving part no longer works.

The capability involved is computer use, in which Claude operates a computer interface. With Claude Haiku 5.5 on the Claude API and on Google Cloud, computer use needs the `computer_toolset_20260801` toolset. This is a breaking change for code written for Claude Haiku 4.5.

Swapping the model is therefore only half of the migration. The broker's agent also has to replace its earlier computer use tool with `computer_toolset_20260801`, and the same step would be required if it called the Claude API directly.